**Carbone Skill: what it is**

The Carbone Skill is a plugin listed in the Claude plugin marketplace, where it is presented as the official templating reference for Carbone. Carbone is a declarative templating language. According to the marketplace listing, the skill gives Claude complete knowledge of that language. The listing's one-line summary names six subject areas: tags, loops, conditions, formatters, aggregators and output formats. The claim of completeness is the listing's own description of the skill.